The `anthropic-beta: managed-agents-2026-04-01` header is one of four headers on raw HTTP requests to the Claude Managed Agents API, which is in beta. The other three are `Content-Type: application/json`, `x-api-key` carrying the API key, and `anthropic-version: 2026-10-21`. A developer who calls the API with cURL rather than an SDK can define all four once in a bash array and expand it in each command as `"${HEADERS[@]}"`.

```bash
export ANTHROPIC_API_KEY="your-api-key"

HEADERS=(
  -H "Content-Type: application/json"
  -H "x-api-key: $ANTHROPIC_API_KEY"
  -H "anthropic-version: 2026-10-21"
  -H "anthropic-beta: managed-agents-2026-04-01"
)
```